**We have a Claude Console organization for our API work. Can we use the Plugins API from it, for example to remove a Plugin's installation setting?**

No. Claude Platform organizations, the ones managed in Claude Console, have no access to the Plugins API. It is offered to Claude Enterprise organizations only, and that restriction covers the Remove Plugin Installation Setting endpoint, `DELETE /v1/organizations/plugins/{plugin_id}/installation_settings/{target}`, which clears an organization-owned Plugin's setting for the organization or for one RBAC Group.

One more exclusion applies: organizations with HIPAA readiness enabled cannot use the Plugins API either. An eligible Claude Enterprise organization calls this endpoint with an Admin API key that has the `write:plugins` scope.